A designer describes his ticket as "just a UI change": a new button on the settings screen. Reading further, product counsel sees that the button makes a new API call.

That detail matters in the Eight-Category Launch Review Framework of Anthropic's `product-legal` plugin (anthropics/claude-for-legal). The security category asks "New attack surface?" and checks for new endpoints, new data at rest, new access paths and new auth requirements. It is auto-skipped for a UI-only change with no backend, but the framework warns reviewers to confirm that the change really is UI-only, since a "UI change" that adds a new API call is not.

So the category stays in the review. The framework marks security as "Not legal's call alone" and says to loop in the security team. Counsel's role here is to ensure that the security review happened and that any findings are addressed.